Amara builds internal dashboards, and she is adding a panel of her company's Anthropic tunnels. She wants friendly labels on screen, but she also needs a dependable key for each row, and some tunnels come back without a name.

The `anthropic_beta_tunnels` data source in the Anthropic Terraform provider (public beta) gives her two separate attributes. The `id` is the tunnel's unique identifier and is prefixed with `tnl_`. The `display_name` is a human-readable name of 1-255 characters, and it is null if unset. So `id` serves as the key, and the label needs a fallback:

```hcl
data "anthropic_beta_tunnels" "all" {}

output "labels" {
  value = { for t in data.anthropic_beta_tunnels.all.items :
    t.id => t.display_name != null ? t.display_name : t.id }
}
```